**Who signals that a work item is done**

The developer of a recipe-publishing site uses Claude Managed Agents (beta) to reformat submitted recipes, with tools running in a self-hosted sandbox environment. Her Python loop takes each job from the queue and runs the tools right there. She is about to add cleanup code at the bottom of the loop to tell the platform that each job is finished.

With the work poller, that signal is already sent. The poller (`work.poller()` in Python) is the SDK helper that polls the work queue and gives you each claimed session. Its `auto_stop` option controls whether it posts a stop signal for each work item once your loop body finishes with it, and it is on by default.

| SDK | Option | Default | To turn off |
| --- | --- | --- | --- |
| Python | `auto_stop` | `True` | `False` |
| TypeScript | `autoStop` | `true` | `false` |
| Go | `AutoStop` | `true` | `param.NewOpt(false)` |